A film-production company bundled reference footage into its shot-planning plugin, and the upload of the new build now fails with `413`. An earlier attempt, made from a copy of another project's folder, failed with `400`.

Both results follow from the rules for `POST /v1/organizations/plugins/{plugin_id}/versions` in the Claude Enterprise Plugins API. The request body takes the same `files[]` and `release_notes` fields as creating a plugin and must meet the same upload requirements. One rule is added: the `name` in the uploaded manifest must equal the existing plugin's `name`.

- `413` means the request body exceeded 200 MB. The team should trim the footage until the body fits.
- `400` can mean an upload requirement was broken or the manifest name differs. If the copied folder kept the other project's `name`, editing the manifest to match the plugin fixes it.